An editor at a poetry magazine has tuned a critique tool around one older Claude model and asks the developer two things: why Anthropic would take a working model away, and whether it is gone for good.

Anthropic currently deprecates and retires models to ensure capacity for new releases. It acknowledges the downsides: users who value a specific model must migrate, researchers lose access for ongoing and comparative studies, and retirement introduces safety- and model welfare-related risks.

On the second question, Anthropic has committed to long-term preservation of model weights and other measures, described in "Commitments on Model Deprecation and Preservation" (https://www.anthropic.com/research/deprecation-commitments). It hopes to make past models publicly available again at some point. That is a hope without a date, and requests to a retired model fail, so the developer still has to move the critique tool to an active model.